Prompt caching with Claude Opus 5 has a size threshold and a read price. The threshold, called the minimum cacheable prompt length, is 512 tokens, so shorter prompts cannot be cached. Reads from the cache are charged at 10% of this model's base input price, which turns $5 per million tokens into $0.50. The 10% rate is specific to certain models, and others, such as Claude Opus 5.6 at 5%, price cache reads differently.